The treasurer of a tenants' association asks a volunteer developer to justify one line of code. Their tool turns meeting transcripts into minutes through the Claude API, and the developer kept whichever model the Java SDK starter example named:

```java
var params = MessageCreateParams.builder()
    .model(Model.CLAUDE_OPUS_5_6)
    .maxTokens(1000)
    .addUserMessage("Turn this meeting transcript into minutes: ...")
    .build();
```

She asks two things: whether the model is good enough for messy transcripts, and whether the association can afford it.

Those concerns match the two criteria of Claude Platform's Models overview, which compares Claude models by cost and by capability. The developer can read the capability side against the difficulty of the transcripts and the cost side against the association's budget. If the comparison favors another model, the value passed to `.model(...)` is what he changes.